Between 40 and 50 line items is the target length for the Income Statement, while revenue is to be split into 20-30 rows by product and 15-20 rows by geography inside the Revenue Model. These ranges appear in both the completeness standard and the success criteria for the Excel financial model of Task 2 in the initiating-coverage skill, an equity-research skill in Anthropic's GitHub repository anthropics/financial-services.